A newsroom's fact-checking tool has to record an editor-visible note every time a declined question is resent to a second model, so the developer wants the resend to happen inside the application.

Client-side fallback fits. When Claude Opus 5.6 refuses a Messages API request, signaled by `stop_reason: "refusal"`, the application itself retries on another model. There are two ways to build it: use the SDK middleware, or write your own retry code. The other approach, server-side fallback, is a beta feature enabled with a header on supported platforms.

The choice of backup model matters. Claude Opus 5.6's permitted fallback models are `claude-opus-5-5`, `claude-opus-5`, and `claude-opus-4-8`, and fallback credit, which is in beta, applies to those permitted models. The newsroom's retry should therefore target one of the three.